**How to remove a skill from Claude Code**

A skill is a `SKILL.md` file of instructions that Claude Code adds to Claude's toolkit. The removal steps differ by origin, so first work out where the skill came from.

1. **Personal or project skill.** Delete its directory: `~/.claude/skills/<skill-name>/` for a personal skill or `.claude/skills/<skill-name>/` for a project skill. The entry leaves `/skills` during the current session. Content that Claude Code already loaded from the skill follows the skill content lifecycle.

2. **Enterprise skill.** Ask an administrator, who deletes the skill's directory from `.claude/skills/` inside the managed settings directory. On Linux, an example path is `/etc/claude-code/.claude/skills/<skill-name>/`.

3. **Plugin skill.** Act on the plugin that supplies it. Disable or uninstall the plugin from the `/plugin` menu, or run this command:

   ```
   /plugin uninstall <plugin-name>@<marketplace-name>
   ```

   The plugin's skills unload when the change applies or when you restart.

4. **Skill synced from claude.ai.** Turn the skill off for your claude.ai account, in the same place where you enabled it. Restart Claude Code in your terminal and check `/skills`. When the skill is still there, wait 10 minutes and restart once more. Removing the files by hand doesn't hold, because the next sync fetches them again as long as the skill remains enabled on claude.ai.

5. **Bundled skill.** These are the prompt-based skills that Claude Code includes, such as `/debug` and `/loop`. Set `disableBundledSkills` to `true` to turn them off, or give a single skill the value `"off"` in `skillOverrides` to hide it. `/doctor` stays typable under `disableBundledSkills`; hide it with the `DISABLE_DOCTOR_COMMAND` environment variable or a `"doctor": "off"` entry in `skillOverrides`.